**Turning off background agents for a whole organization in Claude Code**

*I administer Claude Code for our engineers, and we don't want anyone launching agents in the background. What do I set?*

Use the Boolean `disableAgentView`:

```json
{
  "disableAgentView": true
}
```

Setting it to `true` switches off background agents and agent view, which covers four things: `claude agents`, the `--bg` flag, the `/background` command, and the on-demand supervisor. The key works in user, project, local, and managed settings files, but to enforce it across an organization you should deploy it through managed settings. Out of the box the key is unset and agent view is available, which is also what `false` means.